**What tipped HubSpot's engineers toward Claude Code over other AI tools?**

The deciding factor for engineering was Claude Code's first-class support for the Model Context Protocol (MCP), which allowed the team to connect Claude directly to HubSpot's existing services and internal systems. HubSpot had evaluated multiple AI tools and identified Claude as one of the preferred solutions in its AI tech stack. Francesco Signoretti, Engineering Lead on HubSpot's Developer Experience AI team, recalled: "When Claude Code came out with Model Context Protocol (MCP) first-class citizen support, we were excited to give it a go."